The `vault_credential.refresh_failed` webhook covers one situation in Claude Managed Agents (beta): an MCP OAuth credential that cannot refresh. Subscribe to it to learn when that happens. It belongs in a monitoring setup next to the session webhooks, such as `session.status_idled`, and the deployment webhooks, such as `deployment_run.failed`. Verify the signature on each delivery.